Suppose an administrator of a Claude Enterprise organization wants an ID-to-name table of every plugin in the marketplaces that the organization owns. No manual paging is needed in Python, because iterating over the SDK's result pulls each additional page as the loop reaches it:

```python
import anthropic

client = anthropic.Anthropic()  # Enterprise Admin API key in ANTHROPIC_API_KEY

plugins = client.organization.plugins.list(owner_type="organization", limit=20)
names = {plugin.id: plugin.name for plugin in plugins}
```

Entries arrive with the newest plugin first, 20 to a page. The Plugins API method doing this work is `client.organization.plugins.list`, and `owner_type="organization"` is the argument that selects the organization's own marketplaces.